An admin connecting OneLogin to Claude needs an Audience (Entity ID), an ACS URL and, where SCIM provisioning is available (Enterprise plans and eligible Console organizations), a set of SCIM credentials. These values are not obtained by writing to Claude's Support team. They appear inside the Claude organization's own settings, in the WorkOS setup flow. The recommended order is to begin that flow, leave it open, and then work through the OneLogin Admin portal beside it.